**Decision guide: Code Review or the Claude Code GitHub Action**

Claude can work on GitHub pull requests (PRs) in two ways. Code Review is a managed service that an organization turns on. The Claude Code GitHub Action, `anthropics/claude-code-action@v1`, is a step that a developer wires into a GitHub Actions workflow. Three questions separate them.

*Is the job only to review PRs?* Choose Code Review. Anthropic hosts it and runs it on its own infrastructure, and it reaches pull requests through the Claude GitHub app, so the team has nothing to build or host. It is the recommended starting point.

*Is the organization on an eligible plan?* Code Review is available on Team and Enterprise plans.

*Does Claude need to do something rather than comment?* Then the job has outgrown Code Review. The service posts findings and stops there: it doesn't push fixes, and it never approves or blocks a PR. A person reads the findings, makes the decision, fixes the code and pushes. The GitHub Action is built for custom CI work beyond review. It runs the agent on PR comments, on scheduled jobs and on any GitHub event, and its steps show up in the Actions tab like those of any other workflow.

Some typical needs and their fit:

- Inline comments on problems in a PR: Code Review.
- A teammate asks for a change in a comment and wants it implemented: the GitHub Action.
- A report produced every morning: the GitHub Action on a schedule.
- An automatic approve-or-block verdict: not Code Review, which leaves that call to a human.

A sensible order is to enable Code Review first and add the action at the moment Claude has to act in CI.